**Task budgets for Claude: GA yet? Which platforms? Any header needed?**

They are in beta, and requests must carry the beta header `task-budgets-2026-03-13`. A task budget is an advisory token allowance that Claude paces itself against across an agentic loop. The beta is available on these platforms:

- Claude API
- Claude Platform on AWS
- Claude Models on Google Cloud (Anthropic managed)
- Claude Models on Google Cloud (Google managed)
- Microsoft Foundry

The status is beta on all five. With the Anthropic Python SDK, you supply the header as an argument to `client.beta.messages.stream(...)`:

```python
betas=["task-budgets-2026-03-13"]
```